**Questions and answers: does the LunarCrush plugin fit the job?**

*What is LunarCrush, and where is it found?*
It is a plugin in the Claude marketplace on claude.com. Its stated role is adding real-time social media data to searches, and the listing's "Add to Claude" link installs it.

*I want current social signals inside an AI workflow. Does the plugin claim to provide them?*
Yes. The listing says users can "Stream real-time social metrics, sentiment analysis, trending topics, and market data directly into your AI workflows." Someone who wants to see which topics are trending, or what sentiment surrounds a subject, is asking for data types that this sentence names.

*Is the data only social, or does it include markets too?*
By the listing's account it includes both. Market data is one of the four streamed types, alongside the three social ones: metrics, sentiment analysis and trending topics.

*How many tools does the plugin list, and what are they called?*
There are eleven. Two carry the names of asset classes: Cryptocurrencies and Stocks. Three share a prefix: Topic, Topic_Time_Series and Topic_Posts. Creator and Post are listed as well. The remaining four are List, Search, Fetch and Authentication.

*Who is making these claims?*
The descriptions of real-time streaming and of the data types come from LunarCrush's Claude marketplace listing, so they should be read as that listing's statements about the plugin.